While cloning an old repository as the starting point for a screenplay-feedback app, a freelancer finds `claude-fable-5` in one settings file and `claude-mythos-5` in another. Neither has a minor version, and she suspects that they are typos or dead names.

Both are real Claude API model IDs. `claude-fable-5` is Claude Fable 5 and `claude-mythos-5` is Claude Mythos 5, the older versions that people call "fable 5" and "mythos 5". They are still served. They are not the recommended starting point, though. For new work, Claude Fable 5.2 is preferred over these two older models, and its ID is `claude-fable-5-2`. Since the screenplay app is a fresh product, she replaces both strings with `claude-fable-5-2` and keeps the older IDs only in the original project.